**Check and expired records in Linked billing domain proof**

**Check** is the button in the Claude Console that tests the DNS TXT record proving a Linked billing app's domain, and it can report that the record has expired. A record is valid for 30 days, counted from the moment the Console first displays it. After an expiry message, click **Get a new record** and add the replacement to the domain's DNS. Linked billing apps are part of Claude Platform OAuth, a beta.